# Code review: moving a service from Amazon Bedrock to Claude Platform on AWS

A TypeScript service is moving from Amazon Bedrock's `bedrock-runtime` endpoint to Claude Platform on AWS, the Anthropic-operated platform accessed through an AWS account. The team's motive is timing: features typically reach Claude Platform on AWS the same day as the Claude API, subject to feature limitations, whereas both Bedrock endpoints follow the Amazon Bedrock release schedule. The pull request summarizes its settings like this:

```
SDK client:    AnthropicBedrockMantle
Base URL:      bedrock-mantle.{region}.api.aws
Beta features: anthropic_beta field in the request body
```

**Client.** `AnthropicBedrockMantle` is the client for `bedrock-mantle`, Bedrock's other endpoint. The old endpoint, `bedrock-runtime`, uses `AnthropicBedrock` or the Bedrock SDK. For Claude Platform on AWS the client is `AnthropicAWS`, spelled `AnthropicAws` in TypeScript, and it is in beta.

**Base URL.** This host is still Bedrock, serving the Messages API at `/anthropic/v1/messages`. The previous host, `bedrock-runtime.{region}.amazonaws.com`, serves Bedrock Converse and InvokeModel. The destination should be `aws-external-anthropic.{region}.api.aws`, which exposes the Claude API at `/v1/{endpoint}`.

**Beta features.** The `anthropic_beta` body field is how InvokeModel requests on `bedrock-runtime` enable the betas Bedrock supports. Claude Platform on AWS takes `anthropic-beta` headers and passes them through, with some feature limitations. The `bedrock-mantle` endpoint uses a header of the same name, but only for betas that Bedrock supports.

The corrected summary reads:

```
SDK client:    AnthropicAws
Base URL:      aws-external-anthropic.{region}.api.aws
Beta features: anthropic-beta header
```